Rafael manages engineers at an online furniture shop, and before he lets a designer use Claude for specs he wants to know what document will land in front of his team.

The `design-handoff` skill, in the design plugin of Anthropic's anthropics/knowledge-work-plugins repository, defines it with a Markdown template that opens with this heading:

```markdown
## Handoff Spec: [Feature/Screen Name]
```

Nine sections follow, four of them text or lists and five of them tables with fixed columns:

- Overview
- Layout
- Design Tokens Used (token, value, usage)
- Components (component, variant, props, notes)
- States and Interactions (element, state, behavior)
- Responsive Behavior (breakpoint, changes)
- Edge Cases
- Animation / Motion (element, trigger, animation, duration, easing)
- Accessibility Notes

Overview describes what the screen or feature does and the user context, while Layout covers the grid system, breakpoints and responsive behavior.